The Claude desktop app provides the full experience of Claude Cowork, the product where a user hands Claude a task to carry out. On desktop, Claude can also use the user's local files and browser, and Anthropic calls it the place for deep work. The web and mobile versions open Cowork to users who couldn't install a desktop app.